`fallback_credit_token` is the request parameter that redeems fallback credit, a Claude Messages API beta that lowers the cost of retrying a refused request. Its value comes from `stop_details.fallback_credit_token` on the refusal. The retry has to be the same request, go to a permitted fallback model, and be sent within 5 minutes. In this Python SDK example, `refused` is a `claude-opus-5-5` response obtained with the same beta, `messages` and settings:

```python
retry = client.beta.messages.create(
    model="claude-opus-4-8",
    max_tokens=1024,
    cache_control={"type": "ephemeral"},
    messages=messages,
    fallback_credit_token=refused.stop_details.fallback_credit_token,
    betas=["fallback-credit-2026-07-01"],
)
```